**Q: If you had to bet on one Okta misconfiguration behind a failed Claude API federation exchange, which would it be?**

An `issuer_url` mismatch, which is the most common Okta-side cause. In Workload Identity Federation (WIF), the federation issuer you register with Anthropic must use your Okta custom authorization server's URL, including the `/oauth2/<auth-server-id>` path; the built-in default server uses `/oauth2/default`. The Okta org authorization server is not usable, because Okta does not publish signing keys for the tokens it issues directly. A correct registration looks like this:

```json
{
  "name": "okta-prod",
  "issuer_url": "https://acme.okta.com/oauth2/aus1a2b3c4d5e6f7g8h9",
  "jwks": { "type": "discovery" }
}
```